**Links inside forum posts returned by my search function**

*My agent on the Messages API has a client-side tool that returns forum posts written by strangers, and it also has web fetch. I'd rather links in those posts weren't fetchable. Possible?*

Yes, through `url_sources`. URLs in client-side tool results normally count as having appeared in the conversation, which makes them eligible for fetching. This setting removes that source:

```json
{
  "type": "web_fetch_20250910",
  "name": "web_fetch",
  "url_sources": {
    "client_tool_results": { "type": "none" }
  }
}
```

With it, Claude won't fetch a URL that shows up only in your tools' results. It is one way to reduce data exfiltration risk, but residual risk remains, so use web fetch only in trusted environments or with non-sensitive data.